`read:compliance_activities` and `read:compliance_user_data` are separate Compliance API scopes, or permissions, for an Enterprise Admin API key. The first reads the Activity Feed. The second reads user content and records: chats, files, projects, artifacts, session transcripts, organization users, group members, and user preferences, which are in beta. One key can hold both when it has to read the feed and the content. Neither scope functions unless the Compliance API is on.